After a config change, Dele's Claude apps gateway won't boot. He had tried to identify his company's traffic by overriding `user-agent` in the fixed headers for one provider, and the startup error names exactly that header.

The gateway reserves certain names in an upstream's `headers:` map and refuses to start when `gateway.yaml` uses one. The reserved names include `authorization`, `x-api-key`, `host`, `content-type`, and `user-agent`, along with any name that starts with `anthropic-`, `x-goog-`, `x-amz-`, or `x-amzn-`.

Dele can move his label to a name of his own and have his proxy read that instead:

```yaml
    headers:
      x-source: claude-apps-gateway
```

His replicas all need Claude Code v2.1.277 or later for `headers:`, and the provider will also receive `x-source` unless the proxy removes it.